**Q: Am I right that the people running claude-tag-plugins can reject a commit or delete a comment over conduct?**

Yes. Under the Code of Conduct for anthropics/claude-tag-plugins, community leaders have both the right and the responsibility to remove, edit or reject comments, commits, code, wiki edits, issues and other contributions that are not aligned with the Code. They will communicate reasons for moderation decisions when appropriate, so an explanation is not promised in every case. More broadly, community leaders are responsible for clarifying and enforcing the standards of acceptable behavior, and they take appropriate and fair corrective action in response to behavior they deem inappropriate, threatening, offensive or harmful.